The quarterly donor updates that Claude Cowork drafts for Lena, a nonprofit communications officer, have the right words but look generic. She spends an afternoon each time moving the text into her organization's slide design, swapping the typeface and dropping in the logo.

Lena can give Claude those materials up front by putting them in a skill, the reusable folder of files that teaches Claude Cowork how to do a specific kind of work. Files of this sort are called assets. They are the raw materials a skill draws on to produce real-looking output, and they include logos, brand templates, slide masters and fonts.

For her donor update skill, she would add the organization's logo, slide master and font files as assets alongside SKILL.md, the file that holds the skill's written instructions.